Saturday dates in an API response alarmed a developer at a Boston comedy club's booking site, who had asked for an agent to run on Friday evenings at 8:00.

She had created a Claude Managed Agents scheduled deployment (beta header `managed-agents-2026-04-01`), which starts a new session on each cron firing, and was reading the right field. `schedule.upcoming_runs_at` in the creation response lists the next fire times, and checking it confirms that the expression and timezone were parsed as intended. The timestamps are in UTC:

```json
"schedule": {
  "type": "cron",
  "expression": "0 20 * * 5",
  "timezone": "America/New_York",
  "last_run_at": null,
  "upcoming_runs_at": ["2026-05-09T00:00:00Z", "2026-05-16T00:00:00Z", "2026-05-23T00:00:00Z"]
}
```

Midnight UTC on those dates is 8:00 PM on Friday in `America/New_York`, so her schedule is correct. The list shows the exact configured times, while real execution is jittered by up to 15% of the interval between runs, floored at 5 seconds and capped at 9 minutes.